**Putting a Claude call inside the job that made it**

A travel-itinerary planner traces each booking job with OpenTelemetry, but its Claude requests show up outside the job's trace. Its flight-search tool has the same trouble: spans the tool creates don't appear under the tool's own span.

The Anthropic SDK emits a span, a timed record of work, for each request and for each tool use that its tool runner runs. For SDK spans to nest under yours, make the SDK call from inside one of your own spans, here the booking job's span. Also confirm that the tracer provider, which creates spans and passes them to your exporter, is registered before the first traced call.

Go needs one extra step: start any spans your tool creates from the `ctx` that the tool runner passes to the tool.